**New to Claude Managed Agents. Must I do everything by API on Claude Platform on AWS, or is there a UI for the pieces?**

There's a UI. The Claude Console at `platform.claude.com` has a page for viewing and managing each of these resources:

- **Agents** holds agent definitions.
- **Environments** holds the cloud sandbox configurations that sessions use.
- **Credential vaults** holds the vaults used for session authentication.
- **Memory stores** holds persistent agent memory.
- **Webhooks** holds webhook endpoints.

You reach the Console by signing in from the Claude Platform on AWS page of the AWS Console. On pages such as **Agents** and **Credential vaults**, what you can view and manage depends on your principal's IAM policies.